**Q: If we leave Claude's Enterprise plan, does our list of blocked Purview labels keep working?**

Don't count on it. Sensitivity label blocking, which keeps Claude from working with Microsoft 365 content that has the Microsoft Purview labels you chose, is a beta for Enterprise plans. Once an organization moves off the Enterprise plan, the feature isn't available anymore. Enabling HIPAA has the same effect.

In either case you can't add labels, and the labels already on your list may not be blocked. Removal still works, so you can take existing labels off the list even though you can't put new ones on it.